**Did the `request-id` header go away when Anthropic put request IDs into error bodies? I don't want my parser to break.**

No, the header stayed. The change on August 19, 2025 was an addition: request IDs began to be included directly in Claude API error response bodies, alongside the existing `request-id` header. After that date, the request ID for an error was available in two places, the body of the error response and the header. A parser that reads `request-id` from the headers kept its source, and code that handles only the error body gained a way to get the ID as well.